**New information, no visible reply**

A teammate posts an extra detail about a bug that Claude is already investigating in a different thread, and nothing appears in response. The message may still have been used. With the default **Respond automatically** option, Claude Tag forwards such a message to the working session handling that task and stays silent in the channel, which is known as a hand-off to work already in progress. To see any effect, check the thread containing the ongoing work, where Claude reports resulting changes.